Where should a new time range begin so that it neither skips nor repeats any moment of the previous one? When polling Claude Platform's Compliance API Activity Feed, it begins at the timestamp where the last range ended. A poll covering `2026-04-20T07:00:00Z` up to, but not including, `2026-04-20T08:00:00Z` is followed by one whose lower bound is `2026-04-20T08:00:00Z`. Late-indexed activities can still slip past such seamless windows, so they need separate handling. In parameter terms, the rule is to copy the old `created_at.lt` into the new `created_at.gte`.